An internal-tools developer at a construction firm is building a dashboard and wants to feed it activity records from the company's Claude Platform on AWS organization. She would like to use the AWS credentials her scripts already hold, and she needs to tell her manager which permissions to arrange.

The Compliance API and its Activity Feed fit this goal, but the API has to be turned on first. That happens in the Claude Console, and the person doing it needs two things together:

- the Admin role
- the `UpdateComplianceSettings` IAM action

Once the Compliance API is on, her scripts can read the Activity Feed with AWS credentials. The Safety Cases API also becomes usable with AWS credentials at that point, and it is in beta. If she lacks either the role or the IAM action, a colleague holding both can turn it on.